A freelance developer named Tomás is starting from an empty iOS project. His client wants a Zoom virtual agent shown inside their app through a webview, and he is unsure what to build first. The virtual-agent skill in the partner-built Zoom plugin for Claude answers this in its iOS WKWebView lifecycle.

Setup opens with two objects: a `WKWebViewConfiguration` and a `WKUserContentController`. Once both exist, the second step is to add user scripts, which serve two purposes in this lifecycle: context injection and bridge handlers.

These two steps come ahead of everything else in the seven-step sequence. Registering message handlers is step three, and showing the webview controller with the campaign URL is step four. Tomás therefore writes the configuration, the content controller and the user scripts before any code that presents the webview.